Reusable skills that Anthropic's DevRel team relies on in its own work, but that fall outside the official plugin marketplace, are shared in one place: the `skills/` directory of anthropics/claude-code-playground on GitHub. Anyone picking them up should know the terms. They come as-is and without support, and nobody guarantees that they still work. The repository that contains them states plainly that it "is not an official Anthropic product" and describes itself as a playground of things the DevRel team found useful or fun and wanted to share.